`text_editor_20250124`, `text_editor_20250429` and `text_editor_20250728` are the text editor tool types in the Claude Messages API, and they have five optional fields in common. These are `allowed_callers`, `cache_control`, `defer_loading`, `input_examples` and `strict`. Both `defer_loading` and `strict` are booleans, while `input_examples` is an array of maps. An entry can set any of them next to its `type` and `name`:

```json
{
  "type": "text_editor_20250429",
  "name": "str_replace_based_edit_tool",
  "defer_loading": false,
  "strict": true
}
```